**I updated our main Salesforce entries for Claude Desktop to move off the beta. We also have per-group settings, though. Do those matter?**

They do. If a group's permission policy holds its own copy of the Salesforce plugin marketplace entry or the managed MCP server entry, that copy has to be changed to the new values as well.

Go through each group's policy and check both entries. The marketplace entry should use repo `salesforce/salesforce-skills` with ref `claude-prod-ga`. The MCP server entry should be named `salesforce`, carry the new Consumer Key as its client ID, and use `https://api.salesforce.com/platform/mcp/v1/platform/headless` for a production org. A URL still ending in `headless-360` points at the beta server, which Salesforce retires on March 8, 2027.